**Did a travel company use Claude 2 for trip planning? I half remember Lonely Planet.**

That memory is correct. As of August 2023, Lonely Planet's team was using Claude 2 on Amazon Bedrock to unlock decades of travel content and help customers plan memorable trips. Anthropic reported this in its August 23, 2023 announcement that Claude 2 was available on Amazon Bedrock, where it called Lonely Planet one of the world's most trusted sources of travel information. Lonely Planet appeared there as one of three example teams, together with LexisNexis Legal & Professional and Ricoh USA.